After one type error too many, a developer at a furniture marketplace wraps every value in her agent setup with a helper function. Now a different set of lines is flagged.

The Go SDK params for Claude Managed Agents mix two styles. Plain values go into `Name` on an agent, and into `EnvironmentID` and the agent `ID` on a session. Helper wrappers are used elsewhere: `anthropic.String(...)` for `System` and `Title`, `anthropic.Int(...)` for `Version`, and `anthropic.Bool(...)` for a tool's `Enabled`. A session's params show both styles side by side:

```go
Agent: anthropic.BetaSessionNewParamsAgentUnion{
    OfBetaManagedAgentsAgent: &anthropic.BetaManagedAgentsAgentParams{
        ID:      agent.ID,
        Version: anthropic.Int(agent.Version),
    },
},
EnvironmentID: environment.ID,
Title:         anthropic.String("Listing cleanup"),
```

On Go SDK 2.16.0 and earlier, the union field is spelled `OfBetaManagedAgentsAgents`. She removes the wrappers from the plain fields and keeps them on the rest.